**`cache_control` placement on the last stable block**

`cache_control` marks the block where Claude prompt caching writes its entry, and writes happen only at marked blocks. One marker is enough in most cases, provided it sits on the last block that is identical across requests. In this Messages API call with the Python SDK, the varying timestamp comes after the breakpoint:

```python
import anthropic

client = anthropic.Anthropic()
response = client.messages.create(
    model="claude-opus-5-6",
    max_tokens=1024,
    system=[
        {
            "type": "text",
            "text": "<static instructions>",
            "cache_control": {"type": "ephemeral"},
        },
        {"type": "text", "text": "Current time: <timestamp>"},
    ],
    messages=[{"role": "user", "content": "<incoming message>"}],
)
```

Marking a block that changes on every request, such as the timestamp block here, would be safe but unproductive: each request would write a fresh entry that is never read.